**I'm deciding which encryption key operations need a second reviewer. Which CMEK actions in Claude are one-way?**

For a customer-managed encryption key (CMEK), three actions are one-way. Attaching the key can't be undone, and neither can deleting the key's record in Claude. Deleting the key in your key management service (KMS) is something Anthropic can't undo, since it keeps no copy. Disabling the key or revoking Anthropic's access is reversible: you re-enable the key or restore access. That reversal has two limits, because requests that failed in the meantime aren't retried and retention periods aren't paused while the key is disabled. Rotating key material within the same key leaves nothing to undo, though you should keep earlier key versions enabled.